# Lab exercise: locating and counting components on a circuit board photo

**Setup.** Send a 2000x1500 px photo of a circuit board through the Messages API to Claude Haiku 4.5. Ask for the pixel position of the main chip and the number of surface resistors.

**Part 1: interpret the point.** Suppose the reply gives (635, 476). Claude's coordinates are absolute pixels in the image it processed after resizing. Claude Haiku 4.5 is on the standard resolution tier, which downsizes this photo to 1269x952 px. Scaling by 2000/1269 and 1500/952 puts the point near (1001, 750) in the original. Claude Opus 5.6, on the high-resolution tier, does not resize a 2000x1500 px image. Alternatively, pre-resize the photo yourself so that both frames match, and mark the image block with `"oversized_image": "error"` so that any oversized upload is rejected rather than resized.

**Part 2: judge the answers.** Even a correctly rescaled point is approximate, so overlay it on the photo and confirm it. Treat the resistor total as an estimate as well; counts are least dependable when the objects are small and numerous.

**Part 3: vary the input.** Save the photo as JPEG several times in a row, and compare. Lossy formats such as JPEG and lossy WebP make requests smaller and can cut latency, but artifacts can degrade performance, particularly after repeated passes. Open the exact file that goes to the API to see what survived.

**Part 4: recover from a bad answer.** Blurry, pixelated, rotated or very small images (under 200 pixels) invite mistakes and hallucinations. First confirm clarity, quality and orientation, then rework the prompt. If the error remains, flag it with thumbs up/down in claude.ai or contact support.claude.com.